Claude Code's `Invalid API key` error can come from a key you never set yourself. Tools like direnv, dotenv shell plugins, and IDE terminals can load a stale key from a `.env` file in your project. To see what is actually in the environment, run this in the same shell:

```bash
env | grep ANTHROPIC
```

In PowerShell, the equivalent check is:

```powershell
Get-ChildItem Env:ANTHROPIC*
```